The Common Room connector for Claude lists 14 tools on its Claude marketplace page, and every tool name begins with the prefix `commonroom_`. The first seven names in the list cover the catalog, objects, feedback and segments:

```
commonroom_get_catalog
commonroom_list_objects
commonroom_create_object
commonroom_update_object
commonroom_submit_feedback
commonroom_create_segment
commonroom_update_segment
```

Seven further tools with the same prefix make up the rest of the connector's set.